Every month a controller watches her team spend long hours reconciling ledgers and closing the books, and she wants to know whether a ready-made starting point exists before asking engineers to design automation from nothing. Anthropic's deployment guide for financial services, announced on May 5, 2026 in the article "Deploying Claude across financial services," presents 10 pre-built finance agent templates. Two of those named match her problem directly: general ledger reconcilers and month-end closers. The others that Anthropic names are pitch builders, market researchers, and KYC screeners. These five are examples from the set of 10. Anthropic also describes the guide as covering the pre-built finance agent reference architectures that it has shipped.